Customers need a friendly place to type their questions, and the code behind the chat needs to be reachable as a service. A team bringing a Claude-powered agent into its support workflow meets those needs in order. It begins by wrapping its function in a simple service that can take user input and return the Assistant response, which is the API wrapper. It then implements an easy-to-use UI in the browser for talking with the agent, which is the web interface.